Three interns join a university robotics lab on Monday, and the lab's administrator wants them included in the group's area of its Anthropic organization. Afterwards he wants a printout of who is in there.

Workspace members are what he is editing, and the Anthropic Python SDK offers them in beta at `client.beta.organization.workspaces.members`.

```python
members = client.beta.organization.workspaces.members
members.add(workspace_id, **params)  # params: request fields
members.list(workspace_id)
```

`add(workspace_id, **params)` puts a user into a workspace by sending POST /v1/organizations/workspaces/{workspace_id}/members, and it returns a `BetaWorkspaceMember`. The roster comes from `list(workspace_id, **params)`, which sends GET on the same path and returns `SyncPage[BetaWorkspaceMember]`. Both methods take the workspace ID as their positional argument, so the administrator can reuse one variable for the additions and for the final check.